Owen, a contractor finishing a six-month stint at an education company, offers a shortcut: he can generate a token from his own Sentry account in a minute, and the team can hand it to Claude so it can fetch stack traces for their incident threads. His manager hesitates, because Owen's contract ends in March.

The hesitation is sound. For Claude Tag's Sentry connector, an internal-integration token is preferred over a user auth token, so that access is not tied to a person. The connector is meant to run on Claude's own credential, and Owen's user auth token would tie that access to him.

The team should create the token in Sentry under **Settings → Developer Settings → Internal Integrations**, scope it to the projects Claude should read, and enter it in the connect form's **Claude's auth token** field.